An estimator who reads only "Does not meet plant capability" has to go back and work out which constraint failed. Told exactly which requirement was violated, the same estimator may know that a different machine can hold it, that the customer will take a deviation, or that the violation justifies declining the job. This is why the Claude for Manufacturing plugin's `customer-inquiry-intake` skill instructs Claude to name every violated constraint specifically and rules out a blanket failure message.